Employees at a consulting firm keep signing up for Claude on their own with work email addresses, and a few have started separate organizations. The IT manager's workaround so far is a recurring message asking people to stop.

A setting can replace that message: the **Restrict organization creation** toggle. It becomes visible once the firm's domain has passed domain verification, the ownership check in single sign-on (SSO) setup for Claude Team plans, Enterprise plans and Console organizations. The toggle sits under **Security** on the **Organization and access** settings page in Claude (claude.ai/admin-settings/organization).

With it enabled, users can't create new Claude or Console organizations using the firm's verified domains, and that includes personal accounts. The manager has the Team plan's Owner verify the domain, wait for the green "Verified" badge, and switch the toggle on.